**Python: how do I swap in fresh OAuth tokens for a stored MCP credential?**

Update the credential in place. In Claude Managed Agents (beta), an OAuth credential for an MCP server has the type `mcp_oauth` and lives in a vault, the collection of one end user's credentials. Pass the credential ID, the vault ID and a new `auth` object:

```python
client.beta.vaults.credentials.update(
    credential.id,
    vault_id=vault.id,
    auth={
        "type": "mcp_oauth",
        "access_token": "xoxp-new-...",
        "expires_at": "2099-12-31T23:59:59Z",
        "refresh": {"refresh_token": "xoxe-1-new-..."},
    },
)
```

The new access token and its expiry sit at the top level of `auth`, while the refresh token is nested under `refresh`. Running sessions pick up the rotation without a restart, since credentials are re-resolved periodically. This call cannot alter `mcp_server_url`, `token_endpoint` or `client_id`, which are locked after creation.